A bare field called `unit` says little about its meaning, so the Anthropic Java SDK lets a tool class attach descriptions that reach Claude in the tool's JSON schema. Text about the tool goes on the class, which has to be top-level or `static` nested, and text about a parameter goes on the field. Two Jackson annotations from `com.fasterxml.jackson.annotation` hold that text: `@JsonClassDescription` and `@JsonPropertyDescription`. `Unit` is an enum with the constants `CELSIUS` and `FAHRENHEIT`.

```java
@JsonClassDescription("Get the weather in a given location")
static class GetWeather {

    @JsonPropertyDescription("The city and state, e.g. San Francisco, CA")
    public String location;

    @JsonPropertyDescription("The unit of temperature")
    public Unit unit;
}
```